**Q: Has any real company talked about deploying Claude Desktop through its own cloud? I'd like to hear how it went for them.**

Hanwha Solutions has. Sarang Oh, its Analytics/AI Team Leader, is quoted in Anthropic's June 22, 2026, announcement about Claude Desktop on AWS, Google Cloud, and Microsoft Foundry: "We rolled out Claude Desktop fast through our existing cloud environment — no separate vendor contract. Our own LLM Gateway let one team deploy it to hundreds of users worldwide, with no heavy infrastructure build-out." By Oh's account, a single team handled the deployment, using the company's own LLM Gateway.